**Our agent's memory gets noisier the longer it runs. Did we misconfigure how it saves things?**

Most likely you're seeing the normal pattern. An agent in Claude Managed Agents writes to its memory store while it works, and those writes are local and incremental. Across many sessions, that habit leaves duplicates, entries that contradict one another, and notes that have gone stale.

The cleanup tool is a dream, a research-preview feature on the Claude API. A dream is an asynchronous job that reads the memory store along with past session transcripts and produces a new store. Repeated entries are merged there, and anything stale or contradicted is replaced with the latest value. For example, an old note about a preferred indentation style would give way to the newer one.